**Predicting the dimensions Claude will see**

Before uploading an image, you can work out precisely what size Claude will scale it to, prior to padding. Supply the width, the height, the model's edge limit and its visual token limit; the answer is a width and height pair, identical to the input whenever the image already fits. The function that does this is `resized_size()`, published in Anthropic's vision coordinates guide in the part titled "Resize your image before uploading". With that function defined, a Python call using standard-tier limits on a Pillow `image` reads:

```python
target = resized_size(image.width, image.height, 1568, 1568)
```